Organization-level rate limits are read-only in Claude Platform's Rate Limits API. The API, part of the Admin API, lets you list the limits configured for your organization, but it provides no way to update them. Higher organization limits have to be requested separately, outside this API. The only limits it can write are workspace overrides, and those don't get around the restriction, because the lower of the override and the organization-level limit is enforced.